A marketing coordinator at a regional garden centre keeps her numbers in three places: website traffic in GA4, search queries in Search Console, and monthly sales in Google Sheets. Her manager wants one report that shows all of it, and she wonders whether Claude has anything made for that kind of work.

The Claude marketplace lists a plugin called Data Studio Skills - Automations.app. It is meant for building and auditing dashboards in Google Data Studio, the product formerly called Looker Studio. Its skills cover GA4, Search Console, Google Sheets, BigQuery, calculated fields, blends, filters, and secure report sharing, so all three of her data sources fall within its scope. To get it, she opens the plugin's marketplace page and selects "Add to Claude". Since the plugin handles audits as well as new builds, it also suits a dashboard that someone else made.